Looking at a figure in a hillclimb `report.html`, you can work back to the metric type behind it. Mean±sd points to a `"float"` metric. A percentage followed by n/N comes from a `"binary"` one. A float score that has an `explanation` attached to every rep is a `"judge"` metric. These three strings are the possible values of `kind`, a field on each `Metric` (grading criterion) in the hillclimb/v2 `state.json`.

```json
{ "id": "quality", "kind": "judge" }
```